**So once all the final checks pass, the grant-rfp-writer skill just sends the application for me, right?**

It doesn't. In Anthropic's Small Business plugin, passing the skill's pre-submission check is followed by one more step: the owner approves the submission explicitly. For that approval, the owner sees what is going, to whom, and by when. The owner also sees what the submission commits the organization to, which the skill spells out as three things: the certifications, the delivery obligation, and the reporting that follows a win. A clean result on the check does not stand in for the owner's decision.